Prompts typed into Claude Code in the terminal, and the responses that come back, can go unretained by Anthropic whichever of the organization's available models produced them. The exceptions are cases where the law or efforts against misuse call for retention. These exchanges are model inference calls, which are the scope of Zero Data Retention (ZDR) on Claude for Enterprise. One caveat concerns model choice: certain models require data retention by default.